**Fable 5.1, big context, cache duration raised mid-chat. Price of that one turn?**

$2.01 USD, against $0.026 USD for a turn that read the prompt cache. Anthropic measured this on October 21, 2026, at list prices, with just over 100,000 tokens and `max_tokens` at 16. The expensive request is the first 1-hour request that adds a turn to a conversation cached at 5 minutes, because it rewrites the whole prompt at the 1-hour price.

| Model | First 1-hour request | Cache-reading turn |
| --- | --- | --- |
| Claude Fable 5.1 | $2.01 | $0.026 |
| Claude Opus 5.5 | $0.80 | $0.020 |
| Claude Sonnet 5.5 | $0.40 | $0.010 |
| Claude Haiku 5.5 | $0.10 | $0.005 |

The Claude Haiku 5.5 figures are at its long context prices.